**Managing assistants from a deployment script**

A small travel startup runs several Claude-based assistants, and its founder tracks them in a notes file. He wants his deployment script to define new ones, change existing ones, and retire those he no longer uses.

Managed Agents fits this. The Anthropic Python SDK manages its agents in the beta namespace, through `client.beta.agents`:

- `create(**params)`: POST /v1/agents
- `retrieve(agent_id, **params)`: GET /v1/agents/{agent_id}
- `update(agent_id, **params)`: POST /v1/agents/{agent_id}
- `archive(agent_id)`: POST /v1/agents/{agent_id}/archive
- `list(**params)`: GET /v1/agents

The first four return a `BetaManagedAgentsAgent`. `list` returns `SyncPageCursor[BetaManagedAgentsAgent]`, a paginated result of the same objects.

```python
# client is the SDK client; each dict holds that request's keyword arguments
agent = client.beta.agents.create(**create_params)
agent = client.beta.agents.update(agent_id, **update_params)
all_agents = client.beta.agents.list()
retired = client.beta.agents.archive(agent_id)
```

Archiving takes only the agent's ID and uses POST.